A school librarian is preparing a report and has three questions to show visually. How did monthly loans move against the year's target? Which class borrowed the most? How does each month's total divide among fiction, nonfiction and comics?

Each question matches one of the three kinds of graph that Pagespool lists for Graph Maker, its plugin in the Claude marketplace. The first kind is lines over time, which can carry a goal, a normal range and notes; this suits monthly loans, with the target drawn in as the goal. The second kind is bars that compare amounts, which fits the comparison between classes. The third is stacked bars, which show what a total is made of, so each month's bar would be split into fiction, nonfiction and comics. The librarian chooses among them by asking whether the question concerns change over time, comparison or composition.